**Any AWS region is fine for customer-owned storage, isn't it?**

*It's our own bucket, so I figured Anthropic wouldn't care where it lives.*

There are two limits. When you register an Amazon S3 bucket through the Admin API for customer-owned storage in Enterprise Frontier Safeguards (EFS, in beta), the `region` field in `provider_config` has to name a region that Anthropic supports, such as `"region": "us-east-1"`. It also has to be the AWS region the bucket is really in. A mismatch causes a failure when you activate the bucket. Because registration can happen before the bucket exists, make sure that whoever creates it uses the region you registered.